**Clicking Save a second time on an EFS workspace**

Saving again with no edits is the first fix when a customer-owned bucket selection doesn't appear to have worked in the Claude Console. You do it from the **Data retention** page. Should that be impossible, or should it not help, hold back real traffic and contact your Anthropic account team. A save with an Enterprise Frontier Safeguards (beta) bucket switches off Anthropic Human Review, a change that can need up to 2 hours. The sign of success is on the Workspaces page, in the workspace's side panel: **My organization** next to **Case review by**.